A junior architect named Tomasz can open the drawings for the two buildings he works on, while other project folders at his firm are closed to him. Before linking his file storage to Claude, he wonders whether the assistant would reach further than he can, or whether it would see the same set of files.

According to its listing in the Claude plugin marketplace, the Dropbox plugin for Claude respects the user's existing Dropbox permissions, and Claude works only with files the user already has access to. For Tomasz, that means Claude works with the drawings he can already open, and the folders closed to him stay out of scope. During setup he completes Dropbox OAuth, the sign-in step that authorizes the connection, and reviews the permissions the plugin requests before he starts asking about his files.